Zoom SDK headers such as `<zoom_sdk.h>` and `<meeting_service_interface.h>` belong at the end of the include list in a Zoom Windows SDK project. Working backward from them, other standard headers like `<iostream>` and `<vector>` come just before, `<cstdint>` sits in second place to supply `uint32_t`, and `<windows.h>` opens the list.

```cpp
#include <windows.h>
#include <cstdint>
#include <iostream>
#include <vector>
#include <zoom_sdk.h>
#include <meeting_service_interface.h>
```

"This order is MANDATORY and must be followed in every file!" is how the Zoom plugin for Claude puts it, under the heading "Critical Include Order" in its guide "Common Build Errors and Solutions".